Technicians at a pest-control company describe what they find in a crawl space, and an agent proposes a treatment after checking with a second Claude model. The developer's attempt to upgrade the main model came back as a 400 error, although the model ID was typed correctly.

In Claude Managed Agents (beta), that second model is the agent's advisor. The agent's model and the advisor's model have to form a valid pair once an update is applied, and the API rejects an update that would leave them mismatched.

The fix is a single update that sets the new `model` and also changes the advisor to a model that pairs with it. What to send depends on the type of the retrieved agent's `multiagent` block. A `multiagent_20261001` block needs only `type` and `advisor`, while a `coordinator` block must be resent whole.